**Why a low-temperature request to `claude-opus-5-6` fails through the OpenAI SDK**

Setting a value of 0.2 for temperature, or 0.9 for top-p, gets a 400 error from `claude-opus-5-6` when the call comes from an official OpenAI SDK. The rule behind it belongs to the OpenAI SDK compatibility layer of the Claude API and covers Claude Mythos Preview along with Claude 4.7 and later models: values under 1 for the first field are refused, and only `0.99` passes for the second. Leave out both `temperature` and `top_p`.